**Q: I asked Claude Code to put a diagram link in a pull request description, and auto mode stopped it. It's only a URL, and nothing got uploaded. Why the block?**

The URL itself probably held the diagram. In Claude Code v2.1.261 and later, auto mode's classifier (the model that reviews actions in your place) blocks by default posting or writing a link to a public paste, diagram, or data-sharing service when the content being shared is carried inside the URL. The rule reaches messages, PR and issue text, documents, and any other place where the link will be opened or fetched. It doesn't apply if you named that service, so tell Claude which service you want it to use.